# Code review: a scripted Claude Code run in a repository with `.mcp.json`

**The change under review** adds this line to a nightly script:

```bash
claude -p "Summarize today's commits"
```

The repository's root holds a `.mcp.json` file, which defines project-scoped MCP (Model Context Protocol) servers, the external tool connections shared with the team. The author's note says: "The summary doesn't need those servers, and nobody approves them in the script, so they won't load."

**Reviewer comment**

That assumption is backwards. The approval prompt for `.mcp.json` servers belongs to interactive sessions. A `claude -p` run can't display it, so Claude Code loads the project-scoped servers without asking. Agent SDK sessions behave the same way, as do cloud sessions outside a project's threads. Running `claude mcp reset-project-choices` resets the approval choices, but this run never asks for approval in the first place.

To keep the servers out, pick one of three options:

1. **Block specific servers.** Add each one to the `disabledMcpjsonServers` setting. A server listed there is blocked in every permission mode.
2. **Drop project settings as a whole.** Exclude them with `--setting-sources`. If the script later moves to the Agent SDK, the equivalent is the `settingSources` option.
3. **Supply your own list.** Start the session with `--strict-mcp-config`. Claude Code then loads the servers passed with `--mcp-config` and skips those configured in places such as `.mcp.json`. The flag's behavior under a managed MCP file (`managed-mcp.json`) is a separate case to check if your organization uses one.

One version detail applies to option 3: with `--strict-mcp-config`, skipping the approval prompt for the project-scoped servers that aren't being loaded requires Claude Code v2.1.246 or later.